**Troubleshooting: content missing from a Claude Haiku 5.5 extraction report**

This entry covers the Claude Cookbook recipe "Using Haiku as a sub-agent", in which Claude Haiku 5.5 sub-agents (one model call per document, made with the Anthropic Python SDK) read Apple's fiscal 2023 earnings PDFs as page images. The sample Q4 FY23 report has two gaps that need separate diagnoses.

**Symptom 1: the report stops mid-sentence.** The Q4 output ends just after its Gross Margin Analysis begins in section 6, Supplementary Context. The final line reads `**Q4 FY23 vs. Q4 FY22 (Three Months`. The gross margin figures never appear, and neither does the 3–5 sentence closing summary that the prompt asked for. Each extraction call in the recipe caps its output at 2048 tokens:

```python
response = client.messages.create(model=MODEL_NAME, max_tokens=2048, messages=messages)
```

Check this value first when a long, table-heavy report ends abruptly, and read the end of each report to confirm that the summary is present.

**Symptom 2: a section says "Not reported in this document."** Claude Haiku 5.5 wrote this under Key Contributors to Changes in Net Sales in the Q4 sample. That section is complete as written. The pages held only condensed consolidated financial statements (Statement of Operations, Balance Sheet and Cash Flows), so the sub-agent stated the absence and offered no explanations of its own.

A larger output limit cannot fill this second gap, because the information is missing from the input. The PDFs contain no Management's Discussion and Analysis (MD&A), no segment commentary and no narrative from management about what drove net sales. The sub-agent named the documents to review for those drivers: the MD&A section of the Form 10-K or the earnings press release.